**A bucket exists, but no workspace can use it yet**

Creating a bucket in your cloud account doesn't make it available to Claude Platform workspaces. For the Enterprise Frontier Safeguards beta, you follow the setup steps for your provider, either Amazon S3 or Google Cloud Storage, and the bucket then has to clear a check. Until it does, no workspace can use it. The check is **Test setup**, and it is the first thing to confirm if the bucket isn't selectable during workspace creation.